A news archive submits article summaries in bulk, and its code tries to download results immediately. It crashes on an empty link.

The Message Batches API works asynchronously, so the creation response describes a job that has just started. These fields from such a response show it:

```json
{
  "id": "msgbatch_01HkcTjaV5uDC8jWR4ZsDV8d",
  "type": "message_batch",
  "processing_status": "in_progress",
  "ended_at": null,
  "created_at": "2024-09-24T18:37:24.100435Z",
  "expires_at": "2024-09-25T18:37:24.100435Z",
  "cancel_initiated_at": null,
  "results_url": null
}
```

A new Message Batch has `type` set to `message_batch` and `processing_status` set to `in_progress`. Its `ended_at`, `cancel_initiated_at` and `results_url` are all `null`, which explains the crash. The `expires_at` time falls 24 hours after `created_at`. The developer stores the `id`, uses it to poll the batch, and fetches results once `processing_status` becomes `ended`.